Each Anthropic SDK has its own name for the message-accumulation helper:

| SDK language | Helper |
|---|---|
| Python | `stream.get_final_message()` |
| TypeScript | `stream.finalMessage()` |
| Ruby | `stream.accumulated_message` |
| C# | `.Aggregate()` |
| Go | `message.Accumulate()` |
| Java, PHP | `MessageAccumulator` |
| Rust | `.accumulate()` |

The helper gathers all events of a Claude Messages API stream into the complete `Message` object.